Kenji usually works in his terminal, where his settings name the claude.ai Project that his usage is reported under. Today he started a Claude Code cloud session on the same repository and expected that choice to carry over. It doesn't, because cloud sessions follow their own rule.

In a cloud session, Claude Code sends only the Project that Anthropic's servers assign. The `attributionProject` setting, the `CLAUDE_CODE_ATTRIBUTION_PROJECT` environment variable and the `/project` command don't choose it there. Sending the assigned Project requires Claude Code v2.1.332 or later in the session's environment, so that is the version Kenji should check.

Claude Code might not send a Project if the cloud session misses one of the other requirements: sign-in with a claude.ai account, use of the Anthropic API itself, or `CLAUDE_CODE_ATTRIBUTION_HEADER` not being set to `0`. Usage by Project also needs an Enterprise plan that is eligible for Project tags.